Priya administers her company's email and file-sharing setup on Microsoft 365 and has just been asked to help with an Azure project as well. She uses Claude for technical questions, but she wants its answers to come from Microsoft's own documentation.

The Microsoft Docs plugin, listed in the Claude plugin marketplace, fits this need. It connects Claude directly to the official Microsoft documentation on learn.microsoft.com. Through it, Claude has access to documentation, API references and code samples for Azure, .NET, Windows, Microsoft 365, Power Platform and more, so one plugin covers both Priya's existing Microsoft 365 work and the new Azure work. With Microsoft Docs installed, she asks Claude to look up a Microsoft technology topic, and according to the marketplace listing, Claude searches the official docs automatically.